Code that several MCP tools have in common belongs in reusable functions, according to the Python MCP server guide of the mcp-builder skill in anthropics/skills. API calls are its example. One async function opens `httpx.AsyncClient()`, calls `client.request` on `f"{API_BASE_URL}/{endpoint}"` with `timeout=30.0` and any extra keyword arguments, runs `response.raise_for_status()`, and returns `response.json()`. `API_BASE_URL` is the constant holding the service's base address. The guide names this shared utility `_make_api_request`:

```python
async def _make_api_request(endpoint: str, method: str = "GET", **kwargs) -> dict:
```